An L4/L7 round-robin load balancer spreads a client's requests across different backend servers. That behavior breaks a stateful Model Context Protocol (MCP) deployment, where the session state lives on one particular instance and the other backends lack it. Simple stateless load balancers were thus ruled out for MCP under the stateful model, an impediment to scalability that SEP-2575, "Make MCP Stateless", created on 2025-06-18, ranked as the most critical problem with statefulness.